**Our org already has custom data retention for chats, projects, and artifacts. So Claude Tag in Slack is covered, isn't it?**

Only one piece of it is. That custom retention setting doesn't apply to Claude Tag session transcripts or to memory, the notes Claude saves. It does apply to artifacts that a Claude Tag session published to claude.ai, which follow the same retention rules as your organization's other shared artifacts.

Sessions and their transcripts have a separate setting on the Enterprise plan, **Retention period for Claude Tag sessions**. Check one more place as well: if your organization has another retention period that covers cloud sessions, that period can also delete Claude Tag sessions.